Once the next user message arrives, a certain kind of system instruction on Claude Platform stops applying by itself. It is not taken out of the conversation history: it stays there, renders nothing, and adds no input token cost. An instruction that is inserted partway through a Claude conversation and expires in this manner is a turn-scoped system message, one form of mid-conversation system message.